**Q: Was on Opus 5.5 in Claude Code, saw a notice in the transcript, now `/model` shows something else. Why?**

One likely explanation is automatic model fallback. In Claude Code it applies to Fable models, Opus 5.5, Sonnet 5.5, and Opus 5. It moves the session to the fallback model for the flagged category, but only when that category has a fallback model.

You get two signs that it happened: a notice in the transcript, and a different model when you run `/model`. This differs from a fallback you configure yourself with `--fallback-model`, which follows an availability error, lasts for one turn only, and appears as a transcript notice without changing `/model`.